**Localizing an agent's web search results in Terraform**

To localize the web search results of a Managed Agents agent, a Terraform configuration can describe roughly where the user is. Four pieces of information are accepted, each an optional string: an IANA timezone identifier (`timezone`), a region or state name (`region`), an uppercase two-letter ISO 3166-1 code (`country`) and a city name (`city`). In the Anthropic Terraform provider these fields make up the `user_location` attribute, found at `tools.agent_toolset_20260401.configs.web_search.user_location` on the `anthropic_beta_agent` resource.

```terraform
user_location = {
  country  = "US"
  timezone = "America/Los_Angeles"
}
```